**Personal automations stop on a company machine**

Fatima, an analyst at a logistics firm, brought her favorite Claude Code automations to her work computer. The JSON is valid and the files are in the right places, yet none of her commands run. When she types `/hooks`, the menu shows this line and none of her entries:

```text
Only hooks from managed settings run here
```

Her automations are hooks, user-defined shell commands that Claude Code runs at specific points in its lifecycle. The message means that her organization has set `allowManagedHooksOnly`. With that setting, hooks in user, project, and local settings files don't run and aren't listed in the `/hooks` menu.

Moving a hook from `~/.claude/settings.json` to `.claude/settings.json` wouldn't help Fatima, because user and project files are both excluded. Only hooks from managed settings run in her sessions.